# Worked example: one plugin for claude.ai, Cowork, and Claude Code

Priya is an Owner of a Claude Team organization. Her company has built a release-notes plugin that bundles a connector. Product managers work in claude.ai and Cowork, and developers work in the Claude Code command line. An organization can roll out one plugin so that it reaches both groups, and Priya works out which control serves each part.

**Members in claude.ai and Cowork.** She opens **Organization settings > Plugins & skills** and sets the plugin's availability, the setting that decides who can use it, to **Installed by default**.

**The bundled connector.** Which connectors members can add is a separate choice, and it includes connectors bundled with a plugin. Priya goes to **Organization settings > Connectors** (https://claude.ai/admin-settings/connectors) to make that choice for the release-notes connector.

**Developers at the command line.** Plugin policy for the Claude Code command line is set with Claude Code managed settings, separately from availability in **Organization settings**. With managed settings an organization can allowlist marketplaces, force-install plugins, and turn account sync on or off for the command line. Priya wants every developer to have the plugin, so force-installing is the option she looks at.

**A month later.** The plugin's author asks how many people use it. Priya tells him to open the plugin himself, since members on Team and Enterprise plans see usage figures on a plugin's or skill's own page. The **Users (30d)** and **Activity (30d)** figures he finds there are the same ones she sees when she opens the item from the **Inventory** tab.